To feed support tickets into a long-running triage agent, a developer built a local buffer that checks the session's status and releases one message only when the agent looks free.

Most of that machinery is unnecessary with Claude Managed Agents. User events are queued server-side and processed in order, so the client can call `client.beta.sessions.events.send()` without waiting for a response or for a particular session status.

Two states still need handling. A session with `stop_reason: requires_action` has a call waiting on the client, and one with `budget_reached` is paused at its spending cap. Both accept only settle events, which resolve existing work instead of starting more (`user.tool_confirmation`, `user.tool_result`, `user.custom_tool_result`, `user.interrupt`), and a `user.message` gets a 400. With async tools, a session waiting on the client usually does accept a `user.message`. The buffer can shrink to holding tickets during those two states.